**Attaching a vault to a deployment takes two steps**

Giving a Managed Agents deployment a vault (a credential container) works differently from naming its agent or environment, which are referenced by relative path. The vault has to be applied on its own beforehand:

```sh
ant apply vaults/team.yaml
```

The Anthropic CLI then records the vault's ID, which starts with `vlt_`, in `claude-lock.json`. That ID, never a path, is what gets pasted into the deployment file's `vault_ids` field.